**Version 4.16336.0 and editable designs and decks**

Version 4.16336.0 is the minimum that an organization on a third-party provider needs in order to request a design or slide deck from Claude and edit the result. Later versions qualify as well. Anthropic offers this in beta, and the version number refers to Claude Desktop as the organization runs it through that provider.